Looking back over phone activity through Claude, such as missed calls, screened calls, follow-ups and transcripts, is the job of a set of nine plugin tools. They are `get_call_details`, `get_transcript`, `list_agent_calls`, `list_calls`, `list_follow_ups`, `list_missed_calls`, `list_screened_calls`, `mark_call_read` and `search_calls`. This call-review set belongs to Popcorn, a plugin in the Claude marketplace for making calls from a connected phone number.